**Setting precedence among RBAC Groups in Claude Code managed settings**

Precedence among the RBAC Groups that have Claude Code managed settings follows their position in a list, and the first entry ranks highest. A new list must be complete, naming all groups that have settings with no repeats. In the beta Claude Code Managed Settings API, available to Claude Enterprise organizations only, this list of strings is sent to `POST /v1/organizations/claude_code/managed_settings/configuration` as `rbac_group_order`. Its companion, `rbac_group_order_version`, has to accompany it, and neither of the pair is accepted without the other.

```json
{
  "rbac_group_order": ["<highest-precedence group>", "<next group>"],
  "rbac_group_order_version": "<version from the read>"
}
```